Tomás wrote a pre-merge script that checks his team's plugin marketplace and treats any successful HTTP response as a pass. One day a teammate mistyped the repository name, and the script still printed a green check mark.

The script calls Validate Plugin Marketplace Repository (`POST /v1/organizations/plugin_marketplaces/validate_repository`), part of the Plugins API for Claude Enterprise organizations. This endpoint does not refuse a GitHub repository that is missing, that is private, or that lacks the requested branch or commit. It reports the problem: the response is an ordinary validation report whose `valid` field is `false`, not an error.

The fix is to parse the JSON body and decide on `valid`. Tomás now fails the build whenever `valid` is `false`, so a wrong repository name, a private repository, or an unknown branch or commit stops the merge.